**Reading the code: Anthropic's Python SDK loop for refused Claude batch requests**

Claude's batch processing accepts many Messages API requests, runs them asynchronously and produces one result per request. The program below finds the results that a safety classifier declined and resends them.

```python
client = anthropic.Anthropic()
batch_id = os.environ["MESSAGE_BATCH_ID"]
prompts = {
    "question-1": "How do I prevent buffer overflows in C?",
    "question-2": "What does a firewall do?",
}

retries: list[Request] = []
for entry in client.messages.batches.results(batch_id):
    result = entry.result
    if result.type == "succeeded" and result.message.stop_reason == "refusal":
        retries.append(
            {
                "custom_id": entry.custom_id,
                "params": {
                    "model": "claude-opus-4-8",
                    "max_tokens": 1024,
                    "messages": [
                        {
                            "role": "user",
                            "content": prompts[entry.custom_id],
                        },
                    ],
                },
            }
        )

if retries:
    batch = client.messages.batches.create(requests=retries)
    print(batch.id)
```

**Input.** `MESSAGE_BATCH_ID` is an environment variable holding the ID of a batch that has already ended, and `client.messages.batches.results(batch_id)` yields that batch's entries.

**The `prompts` dictionary.** It exists because a result carries a `custom_id` without the request behind it. The program keeps its own copy of each prompt, and `prompts[entry.custom_id]` retrieves it.

**The condition.** Both halves are required. `result.type` must be `"succeeded"`, and the message's `stop_reason` must be `"refusal"`.

**The appended item.** Each retry reuses the original `custom_id` and supplies `params` with three fields. `model` names the second model, here `claude-opus-4-8`; `max_tokens` is 1024; and `messages` holds the prompt as one user message.

**The final guard.** An empty list is false in Python, so `if retries:` skips batch creation when nothing was declined. Otherwise the second batch is created and its `id` is printed.